**I'm new to this, but I assumed a firm like Balyasny Asset Management mostly uses AI agents to automate the processes it already has. Is that still how they think about it?**

No, that describes the firm's earlier approach, by the account of its Chief AI Officer, Charlie Flanagan. Speaking with Anthropic in an interview published September 17, 2026, he said agents had changed the question that Balyasny Asset Management (BAM) asks. In his words: "We used to build expert systems and teach people to automate the processes they already had. Now we ask whether there is a better way to reach the outcome." The starting point has moved from the existing process to the outcome itself.